**Our API traffic goes through a proxy, and the claude-quickstarts review crew keeps reporting the run as not finished. What could cause that?**

The proxy may be dropping auto mode's check. The pull request review crew runs in auto mode, where some commands need a check before they run. If a gateway or proxy between the crew and the API drops that check, Claude Code can refuse the commands that need it, and the crew then reports the run as not finished.

There are two fixes. You can have the gateway or proxy pass the check through, or you can switch the permission mode by setting:

```bash
CREW_PERMISSION_MODE=dontAsk
```

dontAsk is the mode that the authors' benchmark runs used.